`TokenBroker.refresh()`, a private method in the Zoom plugin's TypeScript token cache for Claude-built integrations, POSTs to `https://zoom.us/oauth/token` with `grant_type=account_credentials` and `account_id` as query parameters. Authentication is a Basic header holding base64 of `clientId:clientSecret`.

```ts
const q = new URLSearchParams({ grant_type: 'account_credentials', account_id: this.accountId });
const basic = Buffer.from(`${this.clientId}:${this.clientSecret}`).toString('base64');

const res = await fetch(`https://zoom.us/oauth/token?${q.toString()}`, {
  method: 'POST',
  headers: { Authorization: `Basic ${basic}` },
});
```

A non-OK response throws `token_refresh_failed:<status>`. On success it stores `access_token` and sets expiry to now plus `expires_in * 1000` milliseconds.